# Why Claude for Manufacturing Cannot Wake Itself Up

Claude for Manufacturing, a reference-implementation plugin in Anthropic's claude-plugins-official GitHub repository, has exactly one scheduled chain. Chain 3 rewrites the morning production report overnight, so the report already exists when someone first asks for it. The plugin's scheduling document, `shared/scheduling.md`, calls this the plugin's clearest demonstration of its own concept.

The word "scheduled" needs care. A plugin ships skills, which are markdown files that shape how Claude works. It does not ship a running process, and so it cannot schedule itself. In the document's words, "Nothing inside this repository can wake up at 4am." It warns that pretending otherwise is how a plant ends up believing a report is being produced when nothing is producing it.

Responsibility for the overnight report is therefore divided between two parties, and both halves have to hold. The plugin provides a run that is safe to execute unattended. Such a run asks nobody anything, is idempotent (a repeat run replaces that day's report instead of adding another), and reports its own gaps rather than stalling on them. The host provides the trigger, meaning whatever wakes a Claude session on a cadence.

Chain 3 qualifies for this arrangement because of what it touches. It reads data and produces a page, and it writes to no system of record. It is the only chain in the plugin with no approval gate, and that is precisely why it alone may run unattended. The document states the limit directly: "No other chain in this build should ever be scheduled."